An onboarding bot at a design agency sets up Claude in Slack for each new client project and then logs what it created. Its developer gave it permission only to make changes, and she assumes that she must add read permission so the bot can fetch the result for its log.

With the Claude Tag API, the beta API for Claude Enterprise organizations that manages Claude Tag in Slack, that extra fetch is unnecessary. The response to a change holds the changed resource, even when the Enterprise Admin API key has only the `write:claude_tag` scope. The bot can log straight from the response to its `POST`.

She is right about one thing: `write:claude_tag` doesn't grant reads. It covers `POST` and `DELETE` endpoints only. If the bot later needs to call a `GET` endpoint, its key also needs `read:claude_tag`.